Three tool definitions loaded into context partway through a Claude API request add to the input token count in the same way as any other tool definitions. The search that found them gets no entry in the response's `usage.server_tool_use` object. Both behaviors come from one rule about the tool search tool, Claude's mechanism for on-demand tool discovery: it has no separate server tool meter.